Presuming a clean literal read under-flags risk for the terms most commonly disputed at Markman, the claim-construction stage: structural nouns with a common cognate in the prior art, such as a pointed barb versus any projection. That is the reasoning Anthropic's claude-for-legal repository gives for starting such rows at `literal-construction-dependent` instead of `literal`, absent an express definition in the specification or a Markman order that forecloses the ambiguity. Once either exists, the attorney may demote the row to `literal`. The `/claim-chart` skill has Claude mark these terms `structural-term-cognate` in `_constructions`.